**Q: How do I switch models in the Agent SDK workshop, and which should I pick?**

Change `MODEL` in `config.py` to any model ID that your API key has access to. For example, to run Anthropic's Python Agent SDK workshop on Opus:

```python
MODEL = "claude-opus-4-6"
```

The workshop describes three options:

- `claude-sonnet-4-6` is the workshop's default, fast and cheap.
- `claude-opus-4-6` is slower and pricier but gives the highest quality.
- `claude-haiku-4-5` is the fastest and a good fit for sub-agents, the workers that a main agent delegates to.

You aren't limited to those three, as long as your key can access the model you name.